A media company piloted Claude in its newsroom and podcast Slack workspaces. Arjun, an Owner in its Claude organization, is ready to cover the whole Slack Enterprise Grid and wonders whether the two pilots must be unhooked first.

They should stay connected. In Claude Tag, a pairing links Slack to a Claude organization so that `@Claude` can run there, and workspaces already paired on their own are left as they are while the Grid is paired. They stay paired and keep their Claude data. The Grid-wide code, which begins `enterprise_`, pairs every workspace in the Grid that isn't already paired. Arjun pastes it through **Connect new** on the **Slack** page. The Grid then appears in the **Connected workspaces** list with **Enterprise Grid** and **Active** in the **Status** column.